**Starting from a blank GKE cluster, how far do the Kubernetes deployment steps for self-hosted Claude Managed Agents get me? And are they wasted if we later pick a different cluster?**

They go end to end. You begin with an empty Google Kubernetes Engine (GKE) cluster and finish with a session that runs a tool in a sandbox pod. Along the way you build and push the images, create the database, namespaces and Secrets, and install two Helm charts, `cma-server` and `cma-sandboxes`.

What you learn carries over. On another kind of cluster the steps are the same. Two things differ: the cluster prerequisites and a few chart values. Check both for your target cluster before you reuse values files that you wrote for GKE.